**Comparing the Five Components of the Databases on AWS Plugin**

The Claude marketplace listing for Databases on AWS presents the plugin as a source of expert guidance across the AWS database portfolio, covering schema design, query execution, migrations and the choice of a database to suit a workload. Under "What's included", it names five components and describes each in a different respect.

| Component | What the listing says about it |
|---|---|
| Aurora Dsql | Runs on your computer |
| Awsknowledge | Connects to knowledge-mcp.global.api.aws |
| Cloudwatch | Runs on your computer |
| dsql | Build with Aurora DSQL |
| PostToolUse | Runs after a tool call |

Three of the components are described by location. Aurora Dsql and Cloudwatch share the same note, since each runs on the user's own machine. Awsknowledge differs from those two in being described by the address it connects to, knowledge-mcp.global.api.aws.

The component dsql is described by its tasks. According to the listing, it covers seven of them for Aurora DSQL:

1. Managing schemas
2. Executing queries
3. Handling migrations
4. Diagnosing query plans
5. Diagnosing cluster performance
6. Loading data
7. Developing applications

PostToolUse is the only component described by timing: it runs once a tool call has taken place.

Two names are easy to confuse. Aurora Dsql and dsql are separate entries in the listing, the first being a component that runs locally and the second being the component that carries the list of tasks above.